`-copy_extensions` exists only in OpenSSL 3.0 and later, so the manual signing step for an MCP tunnel server certificate (Claude Platform research preview) avoids it. `openssl x509 -req` instead reads the SAN, authority key identifier and extended key usage from a file given with `-extfile`, which also works on OpenSSL 1.1.x.

```bash
cat > data/tls.ext <<EOF
subjectAltName = DNS:${TUNNEL_DOMAIN},DNS:*.${TUNNEL_DOMAIN}
authorityKeyIdentifier = keyid,issuer
extendedKeyUsage = serverAuth
EOF

openssl x509 -req -in /tmp/server.csr \
  -CA data/ca.crt -CAkey data/ca.key -CAcreateserial \
  -out data/tls.crt -days 90 \
  -extfile data/tls.ext
```